Four error strings sit in a chat thread at an auction house, pasted from different places while staff tried to connect Claude to the lot catalogue. The developer is searching for each one at random.

Claude Enterprise sorts MCP tunnel error messages into four lookup groups: errors in claude.ai, setup errors, tunnel client errors and proxy errors. Where a message came from tells you which group to open.

On Helm, output from the `mcp-tunnel-setup` Job belongs with the setup errors:

```bash
kubectl -n mcp-tunnel logs job/mcp-tunnel-setup
```

A message in the tunnel client's log, or in the output of its `doctor` diagnostic, matches the tunnel client errors. When `doctor` fails its `local proxy` check, pull the proxy's logs and match the error against the proxy errors. The remaining group covers errors in claude.ai.